An operations analyst at a wealth management firm receives a file called `my-skill.skill` from a colleague. She has never seen that ending on a filename and wants to know what kind of file she is holding.

The file is a packaged skill, a module of instructions and optional resources that extends what Claude can do. It comes from `package_skill.py`, the packaging script of the skill-creator skill in Anthropic's anthropics/financial-services repository on GitHub. The format is a familiar one: a .skill file is a zip file with a .skill extension.

Her colleague made it by running:

```bash
scripts/package_skill.py <path/to/skill-folder>
```

The script builds the archive only after the skill passes validation. It names the file after the skill and includes all of the skill's files, with the proper directory structure maintained for distribution.